A marketing agency keeps its house-style skills on Claude Platform on AWS and wants a backup script that copies each skill's contents without being able to alter anything. The developer expects to need some special export permission.

Read actions are enough. The skills routes are covered by five IAM actions under the `aws-external-anthropic` prefix: `CreateSkill` (`POST /v1/skills`), `GetSkill`, `ListSkills` (`GET /v1/skills`), `UpdateSkill` (creating and deleting versions) and `DeleteSkill` (`DELETE /v1/skills/{id}`). `GetSkill` authorizes four routes:

```text
GET /v1/skills/{id}
GET /v1/skills/{id}/versions
GET /v1/skills/{id}/versions/{version}
GET /v1/skills/{id}/versions/{version}/content
```

The last route downloads the skill's content. With `ListSkills` the backup script finds the skills, and with `GetSkill` it walks through their versions and fetches the bytes. Any other principal holding read-only access can download skill content in the same way.